**A conversation deleted in an add-in stays listed**

Suppose a Claude Enterprise user removes a conversation in Claude for Microsoft 365, or in the Claude add-in for Google Docs, Google Sheets, or Google Slides. The Compliance API still lists the matching local session afterward, because the removal is a client-side action. What eventually takes the session out of the list is expiry under the retention period. An integration cannot read a deletion time from the response either, since local sessions, the API's records of activity on users' machines, carry no `deleted_at` field.